**Reviewing a teammate's Python that downloads images and forwards them to Claude. What happens if the URL is broken, and what guard should be there?**

Without a check, the code can take the server's error page, base64-encode it, and treat it as though it were the image. The Claude Cookbook tutorial on passing images to the Claude API (published March 3, 2024) prevents this by calling `raise_for_status()` on the `httpx` response before any encoding:

```python
image_response = httpx.get(IMAGE_URL, follow_redirects=True)
image_response.raise_for_status()  # fail loudly instead of base64-encoding an error page
IMAGE_DATA = base64.b64encode(image_response.content).decode("utf-8")
```

Placement matters: the call belongs after the download and ahead of `base64.b64encode`. A failed download then fails loudly at that line, and no error page ends up in the image block's `data` field.